The Agent SDK Development Plugin, stored as `plugins/agent-sdk-dev` in the GitHub repository anthropics/claude-plugins-official, is a plugin for creating and verifying Claude Agent SDK applications in Python and TypeScript. Its README names Ashwin Bhat of Anthropic as the author and gives the version as 1.0.1. The `/plugins` folder that holds it contains the internal plugins that Anthropic develops and maintains.